# Design note: approvals when calls start mid-stream

**Context.** A support tool lets Claude fill in web forms through the beta browser toolset in the Python SDK. An operator approves actions through `confirm`, the toolset's approval callable. The team wants early start, the tool runner mode that can launch a browser or computer call before Claude's response has finished. Without it, the runner waits for the response to end.

**Configuration.** Pass `stream=True` and `run_tools_eagerly=True` to the runner (`stream: true` and `runToolsEagerly: true` in TypeScript). The loop must be rewritten to consume a stream on each pass.

**Guarantees that stay.** No call runs before the URL policy, the file policy and `confirm` have been consulted. Execution within a toolset remains sequential and follows the order in which Claude wrote the calls. If one fails, that toolset's remaining calls for the turn are stopped.

**What the approval screen must handle.** The SDK may call `confirm` while text is still streaming, so the operator can be asked before the whole turn is visible. An approved call that has started is final. If the response then hits `max_tokens`, or the application leaves the loop, the form action still takes place while Claude never reads the outcome.

**Wording of refusals.** Text in a `ToolError` from `confirm` or from either policy goes to Claude verbatim, so refusal messages omit local paths. The driver follows the same practice: its members catch exceptions and raise `ToolError` (thrown in TypeScript) with text the team wrote. This is needed because the SDK leaves local paths visible in member error text, in lines returned by actions such as `left_click`, in failed download errors and in dismissed dialog messages.